**When a government asks Anthropic for user information**

A person who wonders what happens if a government body seeks information about Anthropic's users can know that the company has written policies for this situation. These are Anthropic's policies for handling governmental requests for user information. Alongside them stands a general commitment about account records: the Terms of Service and applicable law are the sole basis on which Anthropic PBC discloses them.